**Q: Alpha channel mode is on in my Zoom Windows Meeting SDK app. Where does the background mask actually show up?**

It comes with each raw frame. When alpha channel mode (the SDK's background removal mask) is enabled, the `YUVRawDataI420` frame object returns the mask from `GetAlphaBuffer()` and its length from `GetAlphaBufferLen()`. Since the mask is only available while the mode is enabled, the Zoom plugin's raw video capture guide checks inside `onRawDataFrameReceived` that the buffer is non-null and the length is greater than 0, and otherwise handles the frame normally:

```cpp
void onRawDataFrameReceived(YUVRawDataI420* data) override {
    char* alphaBuffer = data->GetAlphaBuffer();
    unsigned int alphaLen = data->GetAlphaBufferLen();
    
    if (alphaBuffer != nullptr && alphaLen > 0) {
        ProcessWithAlphaMask(data, alphaBuffer, alphaLen);
    } else {
        ProcessNormalFrame(data);
    }
}
```